Having inherited a Claude Platform organization from a colleague who left, an IT administrator at an architecture firm wants to know which numbers someone set deliberately for a workspace and which merely follow the company-wide setting. Her first idea was to compare each workspace value with the organization's and treat differences as custom.

No comparison is needed, because the Claude API's List Workspace Rate Limits endpoint (`GET /v1/organizations/workspaces/{workspace_id}/rate_limits`, beta) labels each limit with `source`. When `source.type` is `"workspace"`, a workspace-level override is stored and `value` is that override. When `source.type` is `"organization"`, no override is stored, so the organization's value applies.

One condition matters for her audit: `organization` values are listed only when the `include_inherited` query parameter is `true`, and for those items `value` equals `org_limit`. A request without that parameter shows only `workspace` values.